A dental practice's office manager emails her bookkeeper, Aaliyah, asking why a supplier's invoice has not been paid and who still has to sign off. Aaliyah needs the individual record, not a total.

The NumbersGame Ramp plugin lets an accounting firm pull up that detail from a client's Ramp business inside Claude. It can search bills, card transactions, reimbursements and vendors. It can open a bill with its approval chain, the sequence of approvals on that bill. It can also list GL (general ledger) accounts and accounting fields. Aaliyah would ask Claude to search the practice's bills for that supplier, then open the matching bill with its approval chain. The plugin is read-only, so she can look at the approvals but cannot approve or pay the bill through it.